`artifact_install_as_app_enabled` tells whether members can install artifacts as apps in Claude Desktop. Two further flags concern what those installed apps may request. `artifact_app_permissions_enabled` tells whether they can ask members for permission to use desktop features, such as notifications and keyboard shortcuts. `artifact_app_full_access_enabled` tells whether they can ask members for full access to their computer. Anthropic's Compliance API returns these as Boolean settings from `GET /v1/compliance/organizations/{organization_id}/settings`, the effective organization settings endpoint.